Revoking a token and making a customer-billed Claude API request are calls to different hosts in the Claude Platform OAuth beta. Revocation goes to `https://auth.claude.com/v1/oauth/revoke`, on the same host as the authorization, pushed authorization request (PAR) and token endpoints. The billed request, like any call that works with user profiles, goes to the Claude API at `https://api.anthropic.com`. An integration therefore talks to both `auth.claude.com` and `api.anthropic.com`.